**Q: Where's the switch to enable project tags? I've been through our admin settings twice.**

There isn't one. Project tags, which report Claude spend by the codes attached to projects, are on automatically for eligible organizations, and you get started by having an Owner create a tag.

If you can't find the feature at all, check eligibility. It's in beta on Claude Enterprise plans and isn't available to organizations that:

- have a HIPAA configuration
- use customer-managed encryption keys (CMEK)
- use zero data retention (ZDR), including ZDR for Claude Code
- use minimal data retention
- have data stored outside the US
- route Claude Desktop through their own model provider